A newly hired lawyer at a biotech company installs the ip-legal plugin from Anthropic's anthropics/claude-for-legal repository and immediately hands it a licensing agreement, having skipped setup. The review is designed to go no further in that state. The ip-clause-review skill tells Claude to load the practice profile, the file at `~/.claude/plugins/config/claude-for-legal/ip-legal/CLAUDE.md`, before it reads the agreement. If that file is missing or still contains placeholders, Claude is to stop and send the user to `/ip-legal:cold-start-interview`, the interview that writes the profile. For the placeholder case the skill supplies the wording: "Run `/ip-legal:cold-start-interview` first — I need to learn your practice profile before I can review IP clauses against it." The reason is in that sentence, since the clauses are reviewed against the profile. The lawyer completes the interview and then runs `/ip-legal:ip-clause-review` on the license again.